The Compliance API's two session families, local and remote, follow separate retention rules for Claude Enterprise organizations. Local sessions run on users' machines. Their transcripts are kept for 6 years by default, for the organization's custom conversation retention period when a finite one is set, or for 30 days in organizations with HIPAA readiness enabled. Remote sessions, which include Cowork in the cloud and Claude Tag, work differently: their transcripts have no default retention period.